"Held, no draft" is a section, marked ⚑, of the scheduled-run digest in the speed-to-lead skill of Anthropic's Small Business plugin. A message listed there gets no reply draft, and the owner is told to verify it through a channel already on file. The skill's made-up worked example:

```
⚑ 1 held, no draft
   - "Terrance Bell" — asks you to pay a deposit to a new account today
     → sending domain is one letter off. Verify by the number on file.
```